**Reading the wrong page for the question**

A developer building an astronomy quiz on the Claude API is filling in her project's README. One line reads "how long Anthropic keeps our data". She opens the page on data residency because it has "data" in the title, and the topic turns out to be locations.

For a Claude Console organization, the two terms answer different questions. Data residency sets where inference runs, meaning where Claude processes requests, and where data is stored. Retention is how long Anthropic keeps data, and zero data retention falls under that topic.

Her README line is about duration, so the page to read is "API and data retention". If she adds a line on where requests are processed or where data sits, that one comes from "Data residency".